**Keeping header-routed tenants consistent during OAuth in the MCP Inspector**

Suppose one hostname picks a tenant from a header like `X-Environment: staging`. The OAuth endpoints on that origin need the same header as the MCP endpoint, so the MCP Inspector includes it on discovery (protected-resource and authorization-server), client registration, code exchange, refresh and revocation requests to the server's own origin. An authorization server on a different origin receives none of it: you did not name that server, the server under test did, and such values often hold credentials. The setting being forwarded is the server's custom `headers`.